Mei builds the internal learning portal at an insurance company. She would like to copy Anthropic's AI courses onto it so employees never leave the portal, and her director has also suggested producing a course jointly with Anthropic.

Neither plan is available for Claude Academy, Anthropic's site for courses and tutorials on AI and Claude. Anthropic doesn't offer content licensing and doesn't provide courses for companies to host internally. It also isn't taking on content partnerships right now, because of the number of requests.

Linking is welcome, however. Mei can add links to Claude Academy courses from the company's own site or learning platform, so the portal lists the courses while employees take them at academy.claude.com. Academy is free: people can browse the catalog without signing in, and signing in with a Claude account saves their progress and lets them earn completion badges.